**Dev containers for Claude Code**

A development container, usually shortened to dev container, is a definition of an isolated environment that comes out identical for every engineer on a team who runs it. Installing Claude Code in that container changes where its work happens. The commands Claude runs execute inside the container and not on the host machine. File edits behave differently: changes to project files show up in your local repository while you work, so the results of a session are available on the host.